Friday afternoons disappear for Tomás, an operations lead at a furniture importer. He scrolls through chat channels, reopens email threads and rereads meeting notes to work out what was decided that week, then pastes the pieces into a report by hand.

This sifting through tools and messages for updates and decisions is the part of status reporting that Claude in Claude.ai can take over. Claude queries multiple data sources at once, extracts information from different formats and creates an organized report, which turns hours of manual work into minutes.

To hand the work over, Tomás connects Google Drive, Gmail, Google Calendar and Slack to Claude and confirms that they are toggled on in the chat bar settings. He then writes a prompt that states what he needs tracked and where Claude should look, and asks for one consolidated tracker.